Faced with several hundred tables and one free afternoon, a startup's only data person cannot decide where to begin writing documentation or how deep to go. The tips for creating domain files in the data-context-extractor skill of Anthropic's Data Analyst plugin give two rules about scope. A domain file is a reference for one area of data, such as revenue or users. The first rule is to start with the most-queried tables, with the warning "Don't try to document everything". The second is to include column-level detail only for important columns and to skip obvious ones like `created_at`. Following both, she picks the handful of tables that people query most, describes the columns in them that matter, and leaves `created_at` out of the column table.